**Q: The marketing plugin's competitive-brief skill talks about a competitor's "villain." I assume that means the rival company they attack in their ads?**

That reading is too narrow. In the Narrative Analysis framework of the competitive-brief skill, from Anthropic's knowledge-work-plugins repository, the Villain is the problem or enemy a competitor positions against, and the examples given are the status quo, legacy tools and complexity. It is one of four elements in each competitor's story arc. The Hero is whoever stars in the story, which might be the customer, the product or the team. Transformation is the before/after the competitor promises. Stakes are what happens if you do not act. According to the skill, identifying this arc reveals positioning strategy and emotional appeals.